A helper function at a subtitle-editing service rebuilds AWS resource names from a template and runs under whichever developer's login is handy. The service offers Claude to film distributors on Amazon Bedrock, and the helper is about to tie a distributor's project to its Anthropic record.

For Enterprise Frontier Safeguards (EFS), this beta request links a Bedrock project to a user profile, and both habits need to change. The credential must belong to an Organization Admin. The `workspace_arn` value must be the project's ARN exactly as AWS returned it, so the helper should pass the saved string through untouched. The profile's ID belongs in the URL path:

```python
import os
import anthropic

client = anthropic.Anthropic()

profile_id = "uprof_011CZkZCu8hGbp5mYRQgUmz9"

link = client.post(
    f"/v1/user_profiles/{profile_id}/providers/aws/bedrock_workspaces",
    cast_to=object,
    body={
        "workspace_arn": "arn:aws:bedrock:us-east-1:123456789012:project/proj_abc123def456",
        "application_token": os.environ["APPLICATION_TOKEN"],
    },
    options={
        "headers": {"anthropic-beta": "user-profiles-bedrock-workspaces-2026-10-21"},
    },
)
```

`APPLICATION_TOKEN` holds the project's application token from AWS.